# What should the token-fetching function return?

A warehouse robotics dashboard in Rust calls Claude through a sign-in gateway. The identity server sometimes reports how long a token lasts and sometimes says nothing, and the developer needs to hand both cases to the client.

In the Anthropic Rust SDK (beta), the async function passed to `credentials()` on `ClientBuilder` returns an `anthropic::credentials::AccessToken`. `AccessToken::new()` wraps the secret, and `.expires_in(lifetime)` optionally records how long it is valid. With `token` being a response from the `oauth2` crate, the function ends like this:

```rust
let access_token = AccessToken::new(token.access_token().secret());
anyhow::Ok(match token.expires_in() {
    Some(lifetime) => access_token.expires_in(lifetime),
    None => access_token,
})
```

When the server supplies a lifetime, it is attached; otherwise the bare token is returned. The client caches the token and refreshes it before expiry or following a 401 response.